Olga is prototyping a Windows tool that measures sound levels and inspects video frames during live calls. She needs the unprocessed audio samples and pictures, and she wants to know which types will carry them.

The Zoom Video SDK for Windows has six raw data interfaces, listed in the partner-built Zoom plugin's Windows API reference (anthropics/knowledge-work-plugins). For sound, `AudioRawData` is the audio raw data handler, holding 16-bit PCM. For pictures, `YUVRawDataI420` is the YUV raw data handler in I420 format, `YUVProcessDataI420` holds YUV processing data, and `IYUVRawDataI420Converter` is the I420 YUV converter.

Delivery of video and share data uses two more types. `IZoomVideoSDKRawDataPipe` is the video/share raw data pipe, and `IZoomVideoSDKRawDataPipeDelegate` is the video/share raw data sink. Olga implements the delegate, subscribes it to a pipe, and receives each frame as a `YUVRawDataI420*` in `onRawDataFrameReceived`.